**Why does this person have that limit?**

A help-desk administrator at a university on Claude Enterprise gets a ticket from a lecturer: "My colleague can spend more than I can, and nobody remembers setting a number for either of us." The administrator needs to trace where each cap comes from.

List Effective Spend Limits in the Claude API (`GET /v1/organizations/spend_limits/effective`) shows the origin. It returns one row per (member, period) pair that the member resolves a spend limit for, so a lecturer with both a daily and a monthly limit appears twice. Every row carries a `source`, the scope from which that limit was inherited. A `source` of type `rbac_group` on one lecturer's row and `organization` on the other's would show that the two caps come from different places.

The endpoint serves Claude Enterprise organizations only; Claude Console organizations are not supported.